**Getting quicker Claude Code replies approved for a whole company**

Marisol handles tooling for a game studio. Its engineers want snappier Claude Code replies while they chase crashes, and she needs to know who has to flip the switch.

They are asking for fast mode, a high-speed configuration that makes supported models up to 2.5x faster at a higher cost per token. The place to enable it depends on the product the organization uses:

- **Claude AI on a Team or Enterprise plan:** an Owner enables it at **Organization settings > Claude Code** (claude.ai/admin-settings/claude-code). It is disabled by default on these plans.
- **Console (API customers):** an admin enables it at **Capabilities > Claude Code**.

The studio is on a Team plan, so Marisol asks an Owner to use the Organization settings page. Until fast mode is enabled, turning it on with `/fast` shows "Fast mode has been disabled by your organization." The organization also needs usage credits turned on.